**Q: A colleague told me `extra_body` is the new home for `temperature` in the Anthropic Python SDK 1.x. True?**

Not as a general rule. The default when upgrading to `anthropic` 1.x is to delete `temperature`, `top_p` and `top_k` from SDK calls. Moving one of them into `extra_body` is an exception that needs three things to be true together:

- After the upgrade, the code still sends API version `2023-06-01`.
- That particular call pins an older model.
- The call visibly depends on the setting.

One failed condition is enough to rule it out, and the parameter is removed. Even when all three hold, keeping the setting is a decision for the project owner, so raise it with them instead of applying it everywhere.